`cad-adapter.md` is the CAD adapter reference in the Claude for Manufacturing plugin, published in the anthropics/claude-plugins-official repository. It names Fusion as the CAD backend the plugin reaches today, and the only one. The file asks that everything downstream be built to an adapter surface, a defined set of operations, and not to Fusion's command set directly. Its stated aim is that a second CAD connector "drops in later as an implementation rather than a rewrite."